Walleye Capital's evals, which test AI agents on its researchers' kinds of tasks in a real checkout of its code, serve two purposes for the hedge fund. They show the team where in the workflow it can rely on a model and where a person still needs to be more closely involved. They also help Walleye determine how the instructions, tools, and harness around the model should improve.